**Our Connect app registered a webhook in Jira Cloud a few weeks ago. A teammate says it will stop by itself unless we renew it. Is that right?**

Your teammate is right. Dynamic webhooks in Jira Cloud, meaning those registered by OAuth2/Connect apps, auto-expire after 30 days. To keep one alive, call the refresh endpoint, which extends the expiry:

```
PUT /rest/api/3/webhook/refresh
```

Both the 30-day lifetime and the refresh call are recorded in the endpoint reference of the jira-api skill in Anthropic's claude-tag-plugins repository. That path goes to your own site, for example `https://your-domain.atlassian.net`, like every other Jira Cloud request.